**No error anywhere, yet my session never starts and just shows as queued. I expected a timeout failure by now. What should I look at?**

A queued session in a Claude Managed Agents (beta) self-hosted environment waits rather than failing, so staying queued means no worker is claiming work. Read two fields from the work queue stats: `workers_polling`, the workers that polled in the last 30 seconds, and `depth`, the items waiting to be claimed (`WorkersPolling` and `Depth` in C# and Go). In Python:

```python
import os

import anthropic

client = anthropic.Anthropic()

stats = client.beta.environments.work.stats(os.environ["ANTHROPIC_ENVIRONMENT_ID"])
print(f"depth={stats.depth} workers_polling={stats.workers_polling}")
```

Run this from outside the worker host with your organization API key. Setting `ANTHROPIC_API_KEY` on the worker host exposes an organization-scoped credential to agent tool calls.